**The diagnosing model in an eval hill-climb**

The diagnosing model is the one that reads eval transcripts and proposes changes during a hill-climb, the loop that improves a Claude app against a fixed eval. It does not have to be the model under test, meaning the one the app calls and the eval scores. In the `/claude-api hillclimb` workflow the diagnosing model can be chosen freely unless the user objects, and picking a stronger model for this job is often worth it.